A 403 Forbidden response from a Compliance API call for chats, files, projects, or attachments is a reason to check which kind of key was sent. If the key begins with `sk-ant-admin01-`, it is an Admin API key, and those endpoints are unavailable to it. A Claude Enterprise organization fixes that case by switching to a Compliance Access Key made in claude.ai, whose prefix is `sk-ant-api01-`.